**Q: First step for getting the Claude Code GitHub Action onto a repo? Do I begin in GitHub's settings?**

Begin inside Claude Code, with this slash command:

```
/install-github-app
```

It walks you through two things: installing the Claude GitHub app and setting the Anthropic API key secret on the repository. You need repo admin to run this setup, so someone with that access has to do it if you lack it.

After setup, your workflows call the action as `anthropics/claude-code-action@v1` and can read the stored key with `anthropic_api_key: ${{ secrets.ANTHROPIC_API_KEY }}`.